Prosper Global is a global humanitarian organization that runs more than 200 programs across 35+ countries. Anthropic published a Q&A with the organization in its "Claude for Nonprofits" series, interviewing Nayid Orozco, Prosper Global's AI Solutions and Delivery Manager. The conversation covered a pilot of Claude that involved 13 teams, and 98% of the pilot's users reported faster workflows with Claude.